**Q: What does the SEP process buy MCP? And can a proposal be finalized first and built later?**

The order runs the other way: implementation precedes finalization. That was one of four things that the Specification Enhancement Proposal (SEP) process was meant to ensure, according to SEP-932, the Model Context Protocol (MCP) governance proposal created on 2025-07-08.

The other three concern how changes are examined and remembered. All protocol changes undergo thorough review. Input from the community is collected systematically. Design decisions are documented for posterity. SEP-932 introduced this process as the way to manage changes to MCP. The proposal itself has Final status and stands as a historical record, so it does not reflect changes made after it was finalized.